Dreaming, in Claude Managed Agents, works on an agent's memory in the time between sessions. The Code with Claude session on memory and dreaming describes it as doing two jobs there: it verifies memory and it enriches memory. That same talk pairs dreaming with memory as the two things that turn Claude Managed Agents into self-learning systems.